Reading environments in Claude Managed Agents (beta) comes in two forms: listing them, or retrieving the one whose ID is known. Go developers searching the Anthropic Go SDK for the retrieval method should look for the short name `Get`. The full calls are `client.Beta.Environments.List` for the listing and `client.Beta.Environments.Get` for the lookup by ID, each finished with its own empty params struct.

```go
environments, err := client.Beta.Environments.List(ctx, anthropic.BetaEnvironmentListParams{})
if err != nil {
    panic(err)
}
env, err := client.Beta.Environments.Get(ctx, environment.ID, anthropic.BetaEnvironmentGetParams{})
if err != nil {
    panic(err)
}
```